Late in the evening, Aiko sees test failures and has to decide whether to wake someone. She also wants to know how long to wait on a config revert before doubting it.

The Escalation section of the fictional example test-failures reference in Anthropic's On-Call Kit separates two cases. Failures that are broad and blocking merges are a page-severity incident per `ONCALL.md`. A single-test flake gets a business-hours ping to the owning team, not a page.

For filter or config reverts, the expected resolution window is about 30 minutes. If the executed-test count hasn't recovered by then, the hypothesis is wrong, and triage goes back to the first checks with the skip-set ruled in rather than out. So Aiko pages only for the broad, merge-blocking case, and after a revert she watches the executed count for roughly half an hour.